**Auto-allow versus auto mode in Claude Code**

Auto-allow and auto mode have similar names but are different settings in Claude Code. Auto-allow is a sandbox mode: it belongs to Bash sandboxing, and in it Claude Code approves most sandboxed Bash commands for you. Auto mode is a permission mode, in which a classifier reviews Claude's actions. The first is picked in the `/sandbox` panel under the label "Sandbox commands, with auto-allow".